Tight output caps did not reduce results on every workload Anthropic measured. In one case, limiting each turn to 16,384 tokens produced the same score as allowing 64,000: 94 solved out of 100. The model was Claude Fable 5.1 at default effort, with one run for each limit. The problems were a 100-item subset drawn from SWE-bench Pro.